A school librarian is planning a few weeks of self-study on AI tools before she helps teachers use them. She wants one website with structured lessons, shorter how-to material and some proof that she finished, so that she doesn't have to piece a curriculum together from scattered links.

Claude Academy fits that goal. It became generally available at academy.claude.com, and it brings courses, tutorials and completion badges for Claude and AI together in one place on the web. Its stated purpose is to let people learn Claude and AI in one place.

She opens academy.claude.com in a browser and looks through the courses and tutorials. Browsing needs no sign-in. The completion badges she wants do require it, so she selects Sign in and uses her Claude account.